**Why the old grading script suddenly stopped**

A teaching assistant named Lucía runs a nightly script that uses the Claude API to draft feedback on lab reports. One morning every call from the script is refused. She asks the department's administrator, who explains that he shut off last semester's keys the previous evening.

He had used Revoke API Key, a beta organization endpoint of the Claude API: `POST /v1/organizations/api_keys/{api_key_id}/revoke`. Once a key is revoked this way, two things happen. The key's `status` becomes `archived`, and any request that uses the key is refused. That explains Lucía's symptom exactly. Rerunning her script with the same key won't help, and the administrator can't reverse the step for her, because revocation is permanent. Her script will need a different, working API key before it can run again.